**The redirect back from `auth.claude.com`**

`auth.claude.com` is the host where a user approves an app in Sign in with Claude, a beta service. After approval, it sends the browser to the app's redirect URI with three query parameters: `code` (a one-time code), `iss` and `state`.

```text
https://app.example.com/claude/callback?code=AUTH_CODE&iss=https%3A%2F%2Fidentity.anthropic.com%2Fusers&state=RANDOM_STATE
```

When the user declines, `code` is missing. The redirect has `error=access_denied` and an `error_description` in its place, and `iss` and `state` are still included.